**`SyncPage` and `SyncPageCursor` in beta `list` methods (Anthropic Python SDK)**

`SyncPage` and `SyncPageCursor` are two page types that `list` methods return. `SyncPage` is the type for `client.beta.organization.api_keys.list` and `client.beta.organization.invites.list`. `SyncPageCursor` is the type for the beta `list` methods of external keys, federation issuers, federation rules, federation rule workspaces, service accounts and compliance review notices.

```python
# client is an Anthropic Python SDK client; params holds the request parameters
client.beta.organization.api_keys.list(**params)          # SyncPage[BetaAPIKey]
client.beta.organization.invites.list(**params)           # SyncPage[BetaOrganizationInvite]
client.beta.organization.service_accounts.list(**params)  # SyncPageCursor[BetaServiceAccount]
```